**What to wait for after enabling Enterprise Frontier Safeguards**

A Claude Platform workspace showing Enterprise Frontier Safeguards (EFS) as enabled isn't yet ready for customers. Several things settle separately, and each has its own signal.

**The review setting.** In the Claude Console, open the workspace's side panel on the Workspaces page and read **Case review by**. A correct setup shows **My organization** or **My organization (approved user profiles only)**.

**The access record.** Enabling EFS turns on Access Transparency for the workspace, and it stays on permanently. It logs when Anthropic personnel access covered data, though for up to 2 hours after activation it might record nothing.

**The bucket.** Real traffic waits for confirmation that the bucket change took effect. Send it earlier, and Sealed Safety Data might end up in Anthropic-managed storage.

**The first user profile.** Test requests have their own gate: Anthropic's approval of your first user profile. Two routes lead to it. You can onboard your first customer, or you can use a single user profile for your whole application.

**A gap tied to reused workspaces.** Companies that reuse an existing workspace follow a separate procedure for existing workspaces and Legacy Zero Data Retention (ZDR). If that workspace carries traffic, some requests can stay uncovered by Access Transparency for the full time they're kept, which is a different limit from the 2-hour window.

| Before you send | Confirm |
| --- | --- |
| Test requests | First user profile approved by Anthropic |
| Real traffic | Bucket change in effect |